**Q: Where does the final write-up of a claude-tag-oncall investigation land, and what's in it?**

Look for the post marked `🏁 [Investigation complete]`. The `incident-investigate` skill saves its full ranked report, tables included, for that post, and by default adds a chart of the key signal and/or a mechanism diagram.

Placement depends on the kind of Slack channel. In a dedicated incident channel, one opened for a particular incident, the post is also sent to the channel's top level. In a monitoring channel, a team's standing channel where its alerts land, the post stays in the alert's thread.